**We summarize old turns ourselves and keep the recent ones. Must we rewrite compaction to satisfy preserved thinking on the Claude API?**

A rewrite isn't required. Keep-tail compaction and background compaction have no append-only client-side form without the `compact-2026-09-04` beta, which provides on-demand compaction. Replacing or cutting older turns changes the conversation ahead of the thinking blocks you kept, and that is what the prefix check catches.

When your own code summarizes or cuts, either remove the thinking from the kept turns or send `prefix_mismatch_behavior: "drop_block"` under `thinking.block_binding`, with the `thinking-binding-controls-2026-08-01` beta. A planned drop after your own summary is an accepted use of that setting. Measure the scheme you have, choose `"error"` or `"drop_block"`, and write the decision down.